**Case study: pruning Claude Code variables from an old shell profile**

A developer moving to a new workstation finds four Claude Code lines in `~/.zshrc`. On the old machine, Claude Code ran in the Emacs `eat` emulator; on the new one it will always run under tmux.

```bash
export CLAUDE_CODE_ENABLE_OPUS_4_7_FAST_MODE=1
export CLAUDE_CODE_FORCE_SYNC_OUTPUT=1
export CLAUDE_CODE_FORCE_TERMINAL_IMAGES=1
export CLAUDE_CODE_EXTRA_BODY="$MY_EXTRA_JSON"
```

The fast mode line goes first. Claude Code v2.1.142 removed `CLAUDE_CODE_ENABLE_OPUS_4_7_FAST_MODE`, when the default for fast mode moved from Opus 4.6 to Opus 4.7.

`CLAUDE_CODE_FORCE_SYNC_OUTPUT` had a purpose under `eat`, which implements BSU/ESU yet doesn't answer the capability probe. The variable force-enables DEC private mode 2026 synchronized output on terminals that support it but aren't auto-detected. Under tmux it has no effect, so the line is dropped. `CLAUDE_CODE_NO_FLICKER` is not a like-for-like replacement: it switches to fullscreen rendering, whereas the sync variable never changed the renderer.

The image line waits on a test. `CLAUDE_CODE_FORCE_TERMINAL_IMAGES=1` draws mod `Image` elements as pictures, and it is intended for a terminal that draws kitty graphics protocol images with Unicode placeholders while Claude Code still shows an `Image`'s dimmed `alt` text. There are places where it should not be set, so the developer leaves it out until the new setup is known to qualify.

`CLAUDE_CODE_EXTRA_BODY` stays, as long as `MY_EXTRA_JSON`, the developer's own variable, still holds a JSON object. Claude Code merges that object into the top level of model request bodies, which is how provider-specific parameters with no direct Claude Code option get passed. Some requests outside the conversation, `/model` checks among them, are excluded.